The supported-instruments reference of the instrument-data-to-allotrope skill, part of Anthropic's Bio-Research plugin, catalogs the instruments that have native parsers in the allotropy library. It sorts them into nine categories: cell counting, UV-Vis spectrophotometry, plate readers, ELISA/immunoassay, qPCR/PCR, chromatography (HPLC, LC), electrophoresis, flow cytometry and solution analysis. Every entry gives the instrument's name, its file types and its Vendor enum value, the identifier that names the parser's vendor in allotropy code.